Delete project in the Compliance API (Claude Enterprise only) can fail in three ways for a project in the new projects experience, where a project is one ongoing conversation that Claude coordinates. A 403 corresponds to a delete refused by organization settings. A 409 corresponds to sessions that block the delete. A timeout, a 429 or a 5xx response falls under partial deletes and retries.